Fail-safe architectures let an AI agent move fast while always holding it inside risk parameters that were defined in advance to protect both customers and the institution. Finance demands this design because an agent's choice often has an immediate impact on a customer account, a market position or regulatory standing, unlike in other industries where a decision can be reviewed afterward. Anthropic sets out this argument under the heading "Managing real-time risk" in its October 30, 2025 article "Building AI agents for financial services."